The developers of a travel-booking agent have trimmed their system prompt and removed some tool definitions to cut input tokens on the Claude API. Many customers are midway through long planning chats, and the release would switch everyone to the new prompt at once.

Edits to `system` or `tools` have a price for any conversation already in flight. Its prompt cache restarts. On Claude models that run the preserved-thinking check, which compares the conversation as sent and treats changes to earlier content as edits, the thinking blocks in its history also become invalid.

Where the harness allows it, the team should apply the slimmer `system` and `tools` to new conversations only and let open chats finish on the old versions. If the harness cannot separate them, the cost report for the change should state what in-flight conversations pay at deploy time.